**What does a complete SKILL.md header look like?**

*I learn best from examples. Could someone show a Claude Code skill header that uses the optional settings as well?*

Here is the frontmatter, the YAML block that opens SKILL.md, for an onboarding skill:

```yaml
---
name: codebase-onboarding
description: Helps new developers understand the system works.
allowed-tools: Read, Grep, Glob, Bash
model: sonnet
---
```

Each field gets its own line between the two `---` markers. Every Agent Skill needs `name` and `description`. The optional `allowed-tools` line lets Claude use those four tools without asking while the skill is active, and the optional `model` line picks the Claude model. Bare `Bash` pre-approves shell commands in general, so use it only in skills you trust.